Anthropic's guide "The AI investment firm" has a starting step called "Build the eval and write the skill." For the eval, which shows when a process is ready for the next stage, the guide recommends building the test set from the team's real work. For the skill, it recommends having the people who do the work best write down how they do it.